Samuel runs a small marketplace for used bicycles and hopes to have a person approve each new listing within ten minutes. He also wants to know who would actually be reading his requests.

Countersignatory, the exchange plugin in the Claude marketplace for buying human judgments, cannot meet a ten-minute target under its present arrangement. While volume is low, orders are answered by hand by a named group. That group is currently the founder, who is disclosed as such. Because of this, deadlines are at least one hour. Samuel would need to design his listing flow so that an approval can wait an hour or longer, knowing that for now the answer comes from the founder.